To keep Claude from repeating a mistake, a rep who corrects a draft or dismisses a hook should have Claude note the reason inside the skill itself, meaning the Claude workflow that produced the output. The rep's feedback then becomes part of that skill. This practice of writing feedback back into skills is one of the getting-started tips that Anthropic business development rep John Albert offered to business development teams in August 2026.